A yoga studio owner is running late, and her assistant has to take charge of the live online class until she arrives and resumes control. The freelancer who maintains the studio's site embedded the class with the Zoom Meeting SDK Web Client View, the full-page meeting interface exposed through the `ZoomMtg` singleton.

Two host controls in the Client View skill of the Zoom plugin for Claude fit this handover:

```javascript
// Claim host with host key
ZoomMtg.claimHostWithHostKey({ hostKey: '123456' });

// Reclaim host
ZoomMtg.reclaimHost({});
```

`claimHostWithHostKey` claims the host role using a host key, passed as `hostKey`; the value `'123456'` is only an example. `reclaimHost` takes the host role back and is called with an empty object. To observe the host claim status, the freelancer can also listen for the `onClaimStatus` event through `ZoomMtg.inMeetingServiceListener`.